**Working on an artifact with a teammate**

Team and Enterprise plans let a second person publish new versions of your Claude Code artifact, the interactive page your session put on claude.ai. Your teammate passes Claude the page's URL, or attaches the page through `/artifacts`, and Claude fetches what's currently there and republishes with their changes. Anyone viewing the page at the time watches the update arrive live. To allow this, open the artifact's share dialog, add your teammate, and choose the **Editor** role.